**Errata for our internal wiki page on Claude Managed Agents events**

A review found five incorrect statements. Each is quoted below with its replacement.

**"Webhooks deliver the full event body to any URL we configure in code."** A webhook is an HMAC-signed POST from Anthropic that reports a session state transition. The destination is an HTTPS endpoint registered in the Console, and the payload contains IDs only.

**"Every event we send comes back with `processed_at: null` at first."** The field holds an ISO 8601 time marking when the event finished processing, and it is `null` on a sent event only while that event is queued behind earlier ones. `user.define_outcome`, `user.custom_tool_result` and `user.tool_result` are handled on receipt, so their echo already has the timestamp.

**"For reliability, poll with raw HTTP so that we control retries."** The preferred path in Python is the SDK's beta methods `client.beta.sessions.events.stream()` and `client.beta.sessions.events.list()`, which deal with timeout and retry sanely.

**"Anyone with a Console login can browse sessions."** The session viewer, found under Managed Agents -> Sessions in the Console sidebar, is limited to Developers and Admins. For them it is the no-code debugging tool, starting from a list of ID, name, status, agent, tokens in/out and cost that can be searched by ID and filtered by status or created.

**"Cost is visible only in the session list."** The viewer's Inspector panel, toggled with `d`, has five tabs: Session, Events, Tools, Resources and Threads. Session includes a cumulative-cost chart against the budget beside details and metadata. Threads breaks cost down per thread.